Getting container logs out of the AWS Bedrock AgentCore runtime takes both a permission and a correct name. The permission is `logs:*` in IAM. The name, set in the OTEL config, must end in `-DEFAULT`, so that it reads `/aws/bedrock-agentcore/runtimes/<RUNTIME_ID>-DEFAULT` with the runtime's own ID filled in. Publishing the heartbeat to CloudWatch Metrics depends on something else: the CDK policy has to include `cloudwatch:PutMetricData`. These requirements come from the observability summary in LEARNINGS.md, part of Anthropic's archived riv2025-long-horizon-coding-agent-demo repository, which marks CloudWatch Logs as working "after fixes".